Narrowing Claude API access to a single Azure managed identity starts with that identity's full object ID. Workload Identity Federation offers two equivalent places for it in a federation rule, and the wizard in the Claude Console populates both of them. Trimming the GUID or using a wildcard in the subject match is never appropriate, because additional Microsoft Entra identities would then satisfy the rule. The two places are `subject_prefix`, filled with the entire object ID, and `claims.oid`, which takes the ID as an exact value.